**Resumable Messages: automatic or by hand**

Resumable Messages (Claude API, beta) can be driven in two ways. The SDK can resume automatically, or the application can do the work: enable the feature on the first request, then return the token of each paused response until the turn ends. One setting matters in both modes. If the client limits how long a whole request may take, that timeout should equal or exceed the server timeout, so that the client waits for the response.